`param.SetJSON` has two arguments in the Anthropic Go SDK: the raw JSON bytes come first, and a pointer to the parameter struct comes second. It lives in the `param` package, which has its own import path, and it requires SDK v1.20.0 or later. On a `MessageNewParams`, the attached JSON is what the SDK sends in place of the body fields.

```go
import (
	"github.com/anthropics/anthropic-sdk-go/v2/packages/param"
)

// b: raw JSON bytes, params: anthropic.MessageNewParams
param.SetJSON(b, &params)
```